**Where Enterprise members find skills and connectors in Claude**

Skills and connectors now appear as plugins for members on Claude Enterprise plans, and both are found on the same page. A member who looks for Customize in the sidebar finds its replacement there instead, which is named the Plugins page. This is according to Anthropic's Claude changelog of December 7, 2026.